**Built-in mods in Claude Code: finding them and reading them**

Several features of Claude Code are implemented as mods. A mod is a plugin whose JavaScript or TypeScript handlers, known as hooks, are called inside Claude Code when an event occurs, and a hook may observe the event, rewrite it or answer it. You can learn about built-in mods from a running session or from their code.

In a session, the `/plugin` command lists them. From v2.1.333 onward they appear on the **Built-in** tab, and earlier versions show them under **Installed**. Searching that tab by name tells you whether your session has a particular mod. To confirm that the charts mod is available, for instance, search for `cc-plugin-easel`.

The code for some of them is open to anyone. The `mods` directory of the Claude Code repository (https://github.com/anthropics/claude-code/tree/main/mods) contains `diff`, `agents-md`, `sec-default` and `telemetry`. Each is a whole plugin that ships with its hooks module and tests.

Two of them show how different mods can be. The `diff` mod, listed in `/plugin` as `cc-plugin-diff`, takes over the `/diff` command in interactive terminal sessions and draws its pane. In its code, buttons are tied to keyboard actions, and the mod does its own scrolling. If you disable it, `/diff` remains and Claude Code's built-in version answers the command.

The `agents-md` mod, listed as `cc-plugin-agents-md`, has a different job: it reads `AGENTS.md` in as project instructions, in every session apart from those that can't read that file. Its code also includes a `userConfig` option.